The FeatPaper plugin, found in the Claude marketplace, makes documents and reports as desktop and mobile PDFs and registers them on FeatPaper. Its listing splits these functions by whether a login is needed. Creating documents works without login, and so does downloading files. Registering uploads is the step that requires the user to log in.